A developer at a property management firm wants Claude to reach two services from Slack. The newer one expects a token in a request header, while the older one asks for a username and password.

Both fit credential types in the Claude Tag API (beta, Claude Enterprise plan), set in the `auth` object when adding a credential to a bundle. For the token, he uses `bearer`, whose `headers` field is a list of objects with a `name` and a `value`. For the login, he uses `basic`, which takes `username` and `password`:

```json
{"type": "bearer", "headers": [{"name": "Authorization", "value": "Bearer $TOKEN"}]}

{"type": "basic", "username": "$SERVICE_USER", "password": "$SERVICE_PASSWORD"}
```

The variables expand when the body is a shell heredoc. Anyone who can work with Claude where the bundle applies can have Claude use these credentials, so both should have minimal access.